**The drop-block probe and request shapes Claude Fable 5.2 refuses**

The drop-block probe replays captured Claude API requests to measure preserved-thinking breaks, where a `thinking` block no longer matches its conversation. Captures from an older model may hold shapes that Claude Fable 5.2 rejects before that check runs: `thinking.type` set to `enabled` or `disabled`, a forced `tool_choice` (`any` or `tool`), a final assistant prefill message, and non-default `temperature`, `top_p` or `top_k`. These need converting before measurement. The probe does not touch a prefill, and the resulting 400 appears in its "not evaluated" line.